**Passing reloaded variables to later Bash commands**

After a watched configuration file such as `.envrc` changes, you may want Claude's following Bash commands in Claude Code to use the updated environment. The `FileChanged` hook can arrange this by writing the variables into a file that Claude Code carries forward. The effect is temporary: once the working directory changes, for example through `cd`, and `CwdChanged` fires, those variables are wiped. The file to write to is `CLAUDE_ENV_FILE`.